**Q: So I love that you can click into each research agent's conversation in Deal Desk. How does the finished app know which tabs to show, and where does each tab's live feed come from?**

Each sub-agent in Deal Desk, the Claude Managed Agents workshop app in anthropics/cwc-workshops, has its own thread, and the `solution/` app uses two routes for them. The tab row is populated by `app/api/session/[id]/threads/route.ts`, which lists a session's sub-agent threads with `threads.list`. The feed for one thread comes from `app/api/stream/[id]/thread/[threadId]/route.ts`, which takes that thread's `threads.events.*` and streams them to the UI as server-sent events (SSE).